You want a Claude Managed Agents agent to use a private server reached through an MCP tunnel (research preview on Claude Platform), and your tunnel stack is already running. In the Claude Console, the attachment happens while you start a session, and the agent must be a fresh one, because that dialog box cannot add MCP servers to an existing agent. Go to `platform.claude.com/sessions` with the tunnel's workspace selected, open the dialog box, pick **Create new agent** under **Agent**, and enter a **Name**. Finishing with **Create session** stores the agent and opens the session.